Developers who want to give an integration back to Ory do so through the public ory/integrates repository. For that case, Ory's plugin for Claude Code includes a skill that writes a new Ory Network integration in the form of a contribution to ory/integrates. The skill is ory-contribute-integration, and it is among the six listed for the Ory Agent Plugin in the Claude plugin marketplace.